To remove bottlenecks, engineers at Rakuten run several coding sessions at the same time, a practice that Anthropic's customer case study calls parallel development. To get instant feedback on pull requests, they rely on AI-powered code review. Both practices belong to the workflows that Rakuten built around Claude Code, Anthropic's AI coding tool.